A Claude skill that already exists can be put under Terraform's management, and the value that identifies it for this purpose is its skill ID. The command takes a resource address first and the ID second. With the Anthropic Terraform provider, the address can point to an `anthropic_beta_skill` resource, the beta version of `anthropic_skill`, and the command is `terraform import`:

```shell
terraform import anthropic_beta_skill.example_beta_skill '<skill_id>'
```